A chess-coaching site on Claude Opus 5.6 discovers that a script altered the move notation in one student message, midway through a long game review. The engineer wonders whether all of Claude's reasoning in that review is now spoiled, including whatever comes next.

The damage is narrower. Claude Opus 5.6 has preserved thinking, so the Claude API applies a prefix check to returned thinking blocks, comparing each with the `system` prompt, `tools`, and messages that came before it. A change invalidates only the thinking blocks that already sit after the changed spot. Blocks from the opening moves, ahead of the edited message, remain valid because nothing in front of them was altered. Thinking that Claude generates after the edit is valid too. The invalid range runs from the edited message through the last thinking block that existed when the script ran. Posting notation fixes as new final messages avoids creating that range.